**`file.file_id`, `text.data` and `url.url` under `document.source`**

Under `items.initial_events.user_message.content.document.source` in the `anthropic_beta_deployments` data source of the Anthropic Terraform provider, the `file`, `text` and `url` variants each have one read-only String. `file.file_id` is the ID of a previously uploaded file. `text.data` is the plain text content. `url.url` is the URL of the document to fetch.

```text
items.initial_events.user_message.content.document.source.file.file_id
items.initial_events.user_message.content.document.source.text.data
items.initial_events.user_message.content.document.source.url.url
```